**Comparison: which Claude legal plugins can run as Managed Agents**

All of Anthropic's practice-area legal plugins install with a click in Claude Cowork or Claude Code. A subset is also published as cookbooks, which can be deployed as Managed Agents in the Claude Platform for programmatic use. The table sets the four cookbook plugins beside Regulatory Legal, one of the plugins outside that subset.

| Plugin | What it does | Cookbook for Managed Agents |
|---|---|---|
| Commercial Legal | It checks vendor agreements and NDAs against team playbooks, and it routes escalations with a plain-language summary for business stakeholders. | Yes |
| Corporate Legal | It handles M&A, from diligence across the data room to disclosure schedules, board consents, and the closing checklist. | Yes |
| Litigation Legal | It manages matter intake and portfolio tracking, legal holds, demand letters, subpoena triage, chronologies, deposition preparation, privilege logs, and brief drafting. | Yes |
| Product Legal | It reviews launches against an internal framework, checks that marketing claims are substantiated, and answers risk questions from business teams. | Yes |
| Regulatory Legal | It monitors regulatory developments, filters them to a materiality threshold, compares new rules against a policy library, and tracks gaps and comment deadlines. | Not in the subset |

Corporate Legal reaches beyond deal work, because it can be configured for board work, public-company governance, or entity compliance. Product Legal and Regulatory Legal both measure something against a team's own reference material, but the subjects differ: the first tests a launch against an internal framework, and the second tests new rules against existing policies. Teams can customize the skills in these plugins by layering on their own precedents and playbooks.